Did this Claude API request read from the prompt cache? The place to check is `usage.cache_read_input_tokens`. Did it differ from the previous request, and in which part? That second answer comes from a purely structural comparison of the two requests, one that runs regardless of whether a cache hit occurred. Because it cannot confirm a hit, it should not be read on its own: pair it with the usage figure. The structural comparison is cache diagnostics, and its result is the `diagnostics` object on the response.